**How do I stop managing a Slack channel's Claude settings in Terraform without wiping the channel?**

Our team wants to hand one Claude Tag channel back to its admins and drop it from our Terraform config. Can I just delete the block?

**Answer:** No. With deletion protection off, deleting the block destroys the resource, which removes the channel from Claude Tag, Anthropic's Claude integration for Slack. Swap the channel's `anthropic_beta_claude_tag_slack_channel` resource block for a `removed` block whose lifecycle sets `destroy = false`, then run `terraform apply`:

```hcl
removed {
  from = anthropic_beta_claude_tag_slack_channel.incidents

  lifecycle {
    destroy = false
  }
}
```

After the apply, Terraform no longer manages the channel, and the channel stays in Claude Tag. These resources in Anthropic's Terraform provider call the Claude Tag API, which is in beta and available only to Claude Enterprise organizations.